**Why an MCP tunnel gets a separate CA**

Whoever has read access to `data/` on Docker Compose, or to the namespace's Secrets on Kubernetes, can obtain a CA key stored in a Claude Enterprise MCP tunnel deployment. For that reason your company's certificate authority stays out, and you generate one that serves this tunnel alone. The `openssl req -x509` command for it uses an EC key on `secp384r1`, `-sha384`, and `-days 1825`, with the extensions `basicConstraints=critical,CA:TRUE,pathlen:0` and `keyUsage=critical,keyCertSign,cRLSign`. That validity is 5 years, and replacement is due while more than 90 days remain. This approach is the option named "Your own CA".